**How large a file Claude reads in Cowork**

Before handing Claude a large document or data file in a Cowork project, check its size. A 40 MB file is within what Claude reads, and an 80 MB file is beyond it. The boundary is set for single files: in a Cowork project, Claude reads individual files up to 50 MB.